Your own authorization service gets coarser questions from self-hosted Claude Managed Agents 0.18.0 and earlier. These releases ask about a whole resource, such as a memory store, and never about its parts. If your rules deny only a part of a resource, deny the whole resource before you roll back to one of them.